**Told a Claude gift is coming, but the inbox is empty**

A gift message that never seems to arrive may have been filtered, so look through spam or junk before anything else. Should that search turn up nothing, go back to the sender with one of two requests: verify which email address they used for you, or send the gift link again. These are the steps for a missing Claude gift subscription redemption email.